**Does refusal fallback for Claude Fable 5 have to happen on the server?**

No. Detecting a refused request and falling back to another model can take place in the SDK as well as on the server when working with Claude Fable 5. A developer deciding where that logic should live therefore has two locations to choose from. For a walkthrough of detection and fallback in either location, the Claude cookbook has a guide named "Classifier fallback and billing for Claude Fable 5".